An event planner uses a Claude plugin whose skills help her build run-of-show schedules. The plugin also links to a project-tracking service she has stopped paying for. She thinks the only way to cut that link is to delete the whole plugin and lose the schedule skills with it.

That isn't necessary. The link is a bundled connector, an MCP connector that comes packaged in the plugin and gives Claude access to an outside service. She opens the plugin from claude.ai/customize/plugins/yours, finds the connector under **Connectors** on the plugin's page, and disconnects it. The plugin remains installed. Its skills still load, though any skill that depends on that service can't reach it unless the connector shows **Connected** again.